Before a training refresher, a learning coordinator at a consulting firm wants to know when each employee last did anything with Claude. The List User Activity endpoint of the Claude API, `GET /v1/organizations/analytics/users`, answers with `last_activity_date` on the user's row. The endpoint is for Claude Enterprise organizations and takes an API key with the `read:analytics` scope.

The value is the most recent UTC day, written as YYYY-MM-DD, on which the user had any counted activity. It looks only inside the window that the request asks for, so she should request a window wide enough for her question. The day follows UTC, which may differ from the office's calendar day. If the field is absent from the response, last-activity reporting may not be enabled for her organization: the field is omitted while that reporting is off.